# Design note: a CI workload that manages WIF configuration

**Context.** Our CI pipeline will maintain Workload Identity Federation (WIF) resources on Claude Platform through the Admin API. It authenticates with a federated token, which acts as a service account and carries the `org:admin` scope. We call the federation rule that mints this token the bootstrap rule. A rule binds an issuer (a registered OIDC provider) to a service account.

**Decision 1: a person prepares the admin identity.** A rule with `oauth_scope: org:admin` is required to target a service account that has `organization_role` set to `admin`. Federated tokens cannot assign that role, so an administrator does it with an interactive token from their own login or in the Claude Console. The bootstrap rule is created in the Console, because its scope is beyond what OAuth callers may create.

**Decision 2: the pipeline never writes the admin role.** The restriction holds for new and existing service accounts alike, including one that is `admin` already. Our sync job therefore does not resend `organization_role` as `admin`. Inviting, changing and removing organization admins is also out of scope, since a federated token cannot do those things.

**Decision 3: the bootstrap rule gets its own issuer.** Once an issuer backs a rule whose scope is neither `workspace:developer` nor `workspace:inference` (for example `org:admin` or `workspace:manage_tunnels`), OAuth callers lose the ability to update it. Sharing one issuer would lock the pipeline out of editing it. A dedicated bootstrap issuer leaves the issuers behind workspace-scoped rules open to API updates.

**Decision 4: rules are reconciled in place.** The job fetches a rule's current state with `GET /v1/organizations/federation_rules/{rule_id}` and applies changes to workspace-scoped rules with `POST` on that same path.